**What is Local Falcon in the Claude marketplace?**

Local Falcon is a plugin with its own page in the Claude marketplace, at claude.com/marketplace/plugins/local-falcon. The listing describes it in one line as an "AI visibility and local search intelligence platform". That wording names the two areas the plugin addresses: how a business shows up on AI search platforms, and how it shows up in local search. The page carries an "Add to Claude" link and a list of tool names that Claude gains through the plugin, such as `runLocalFalconScan` and `createLocalFalconCampaign`.